Help desk technician Oksana collects failure numbers from branch offices where a Windows meeting app can't authenticate with Zoom: a 5, a 6, a 7, several 9s and a 10. She needs a next step for each ticket.

These are `AUTHRET_*` authentication codes of the Zoom Windows Meeting SDK, explained in the troubleshooting checklist of the partner-built Zoom plugin in `anthropics/knowledge-work-plugins`. Code 5, `AUTHRET_UNKNOWN`, is an unknown error, and the advice is to check the logs. Code 6, `AUTHRET_SERVICE_BUSY`, means the service is busy, so the office should retry later. Code 7, `AUTHRET_NONE`, is the initial status and has no listed fix. Code 9, `AUTHRET_NETWORKISSUE`, signals network issues and calls for checking the firewall or proxy. Code 10, `AUTHRET_CLIENT_INCOMPATIBLE`, means the account does not support this SDK version, which is resolved by updating the SDK.